**Resuming after an upgrade died partway**

A small team behind a hiking-trail chatbot watched an upgrade of self-hosted Claude Managed Agents fail on Friday evening. On Monday, nobody wants to touch it, fearing that a second run will apply the database changes twice.

The migration, meaning the schema change that runs before the servers start, is safe to repeat. Recovery has three parts: read the migration and server logs, fix the cause that they show, and start the new release again.

Over a weekend, the Kubernetes migration log may be gone, since it can vanish once the migration's Job stops retrying. In that case, run `helm upgrade` again and read the log while Helm waits. With `$server` holding the server Deployment's name, the command is:

```bash
kubectl -n cma-server logs job/$server-migrate
```